**Repeat delivery and idempotency in Zoom Chatbot API webhooks**

An application built on Zoom's Chatbot API can receive events through webhooks, which are messages delivered to the application's endpoint when something happens. One property of that delivery shapes how the receiving code should be written. According to the Team Chat webhook troubleshooting guide in the Zoom plugin for Claude, "Webhooks can be delivered more than once." The plugin is partner-built, lives in Anthropic's knowledge-work-plugins repository, and is meant to help plan, build, and debug Zoom integrations.

The guide states this under the heading "Duplicate Events" and pairs it with a single remedy, which is to add idempotency. Handling is idempotent when processing the same event a second time leaves the result unchanged from the first time. The remedy therefore sits in the receiving application, which has to tolerate a repeat when one comes.

As a way to get there, the guide suggests storing processed event IDs, and it attaches a condition: do this if the IDs are available. The logic of the approach is simple. Once an event has been handled, the application records its ID. When another delivery arrives, the application compares the incoming ID against the stored ones. A match shows that the event was already processed, so the work is skipped, while an unfamiliar ID marks a new event that should be handled and then recorded in turn.